**Max size of one Claude message batch?**

The Claude Message Batches API (`POST /v1/messages/batches`), which runs Messages API requests asynchronously, accepts up to 100,000 requests or 256 MB in a single batch. Check your job against both numbers. Short prompts tend to reach the request count first: a set of 250,000 of them needs at least three batches. Heavy requests, such as ones that carry images, can reach 256 MB with far fewer than 100,000 entries. When your workload exceeds either limit, divide it into several batches and submit each one separately.